**Questions and Answers About Quillit**

**What is Quillit, and who makes it?**
Civicom developed Quillit. The product uses Claude by way of the Claude Platform to streamline qualitative research for market researchers.

**How does Anthropic's case study classify it?**
The industry is listed as professional services, the company size as small and the location as North America.

**What is the product meant to achieve?**
Jason Deniega, Product Manager at Quillit, said the vision is to simplify and accelerate research. By eliminating the time-consuming parts, Quillit wants to let clients concentrate on finding nuances in their data.

**Does research data have to come from a particular platform?**
No. The case study notes that Quillit can accommodate the combination of all types of research data, regardless of the platform used to capture the data.

**What have clients said about handling files?**
One client praised two things: Quillit accommodates multiple file types, and it allows responses to be segmented easily with a single file. The same client said the product is very easy to use "once oriented."

**Can Quillit moderate interviews or produce slides?**
When Anthropic's case study was written, these were ideas under exploration. Quillit was looking at an AI moderator for interviews and at generating PowerPoint files from Quillit reports. Its broader plan at that time was to use Claude to streamline the entire research lifecycle.